**Q: Shopping across several websites. Which Claude product compares the items?**

Claude in Chrome can compare products across different websites. Claude Academy, which collects practical examples at academy.claude.com/use-cases, lists the task as "Compare products across sites." The entry is a 15-minute use case and carries the Personal tag. If you are browsing the page, skip past the Claude.ai and Claude Cowork headings and look under "More ways to use Claude," the group that holds this example along with the other Claude in Chrome ones.